# Decision Guide: What to Do After Claude Finishes Your Print Materials

Once Claude has produced print materials that you are happy with, such as a business card and a flyer, there are three ways to build on the work.

**Choose a brand guidelines document if you want the conversation's decisions written down.** Ask Claude to write a reference document from the insights shared throughout the chat. It can capture the color palette with exact hex codes and usage rules, typography specifications (fonts, sizes, weights, spacing) and the aesthetic principles behind the designs. The result is reusable knowledge that you provide as reference when you work with Claude again.

**Choose a Skill if you expect repeated design requests and do not want to re-explain the brand.** A Skill turns the workflow into something reusable. Have a conversation with Claude about creating a skill that captures your specific branding approach, and then upload your style guidelines and reference documents to it. Future design requests apply this expertise automatically. The time to create one is after the materials have been refined to your satisfaction.

**Choose a digital extension if the brand needs an online presence.** Claude can digitize existing print materials and develop new digital content. A coffee shop might request an HTML page with the same watercolor circles, paper grain effect and layered typography as its cards, containing a hero section with the logo, a menu with prices, and location and hours. Claude can then walk through deployment on Netlify or GitHub Pages.

The practical difference between the first two options is how they are used: you supply the document as reference, while the Skill is applied automatically.